Retrieving a file that a Claude Managed Agents agent has produced involves a short wait: the CLAUDE.md of the "Ship Your First Managed Agent" workshop says anything written under `/mnt/session/outputs/` appears a few seconds after the turn ends, listed by `files.list(scope_id=session_id)`. Giving an agent persistent knowledge has its own timing constraint in those notes. Session creation is the moment of attachment, and later is too late, for the resources called memory stores.